**Catching typos before a push**

Every time Karim edits the files of his podcast show-notes plugin, he squints at brackets and commas, pushes, and later finds that he mistyped a field. He wants to learn about such slips while the code is still on his laptop.

Claude Code, Anthropic's command-line coding tool, has a command that catches a plugin's syntax and schema errors before a push. With Claude Code installed, Karim opens a terminal in the folder that contains his plugin folder and runs:

```bash
claude plugin validate ./your-plugin
```

A plugin with no problems prints `✔ Validation passed`. Otherwise the output lists each error or warning with the file and field it is in, so he fixes those and runs the command again. This step is optional for the Claude plugin directory, and it doesn't check the directory's own requirements.